**Q: In the clinical-trial-protocol skill's blood toxicity template, every Grade 3 event means holding the drug, right?**

Not anemia. In the template hematologic table of Anthropic's skill (anthropics/healthcare repository), Grade 3 anemia (hemoglobin <8 g/dL) continues treatment at the same dose level, with transfusion as needed. Grade 4 anemia is held and transfused until hemoglobin ≥9 g/dL, then reduced one level.

Thrombocytopenia is held at both Grade 3 (platelets 25-<50 × 10^9/L) and Grade 4 (<25 × 10^9/L) until platelets reach ≥75 × 10^9/L. Grade 3 is reduced one level only if recovery takes more than 7 days, while Grade 4 restarts one level lower. Thrombocytopenia of any grade with bleeding also restarts one level lower, once bleeding has resolved too. These are template values for preliminary protocols.